Overrides passed with `agent_with_overrides` in Claude Managed Agents (beta) are scoped to the one session that the request creates. The agent resource stays as it was, and no new agent version is produced. Any other session referencing that same agent is unaffected by the changed model, system prompt, tools, MCP servers, or skills.